"Advancing Claude for Excel and PowerPoint" is an Anthropic announcement that covered three updates. The first was shared conversation context across open Excel and PowerPoint files. The second brought skills, meaning saved and repeatable workflows, into the Excel and PowerPoint add-ins. The third made the add-ins available through Amazon Bedrock, Google Cloud's Vertex AI, and Microsoft Foundry. According to Anthropic, the updates let Claude move between tasks, spreadsheets, and slides so that users work with higher efficiency and quality without re-explaining at every step.